During a phone-repair chat, the shop's system discovers which handset the customer owns, and the developer has been slipping the new rules into a fake user turn so Claude follows them. Mid-conversation system messages are the proper tool on Amazon Bedrock's `bedrock-runtime` endpoint: a message with `role: "system"` placed inside `messages`, partway through the conversation.

They are available through the InvokeModel API on select models. Claude Sonnet 5 does not offer the feature. With that model, or any other that lacks support, there are two ways forward: migrate to a supported model, or put the instructions in the top-level `system` field.

The choice of API matters as well. Converse accepts system instructions through its top-level `system` parameter, so a shop integration built on Converse needs to call InvokeModel to add instructions mid-conversation.